Weeks of occasional JSON oddities in a freight-quote email drafter were finally traced to a defect in the project's aging Jackson release. No version exception was ever thrown, so the Java developer began writing a wrapper to patch around the defect and hoped a newer Claude library would absorb it.

Upgrading Jackson is the fix that fits. The Anthropic Java SDK depends on Jackson for JSON serialization and deserialization, and older Jackson versions contain bugs that can affect it. The SDK doesn't work around all Jackson bugs, and it expects users to upgrade Jackson for those instead.

In practice, the developer raises the Jackson version in the Maven or Gradle config, or removes the override so the SDK's default of 2.19.4 applies. The compatible range begins at 2.13.4, but sitting near that floor does not rule out such bugs.